**Smallest first request for programmatic tool calling in the Python SDK?**

Three ingredients: the `code_execution` tool in `tools`, `allowed_callers: ["code_execution_20260120"]` on each tool that Claude should call from its code, and your user message. Programmatic tool calling means Claude writes code in a code execution container, and that code calls your tools.

```python
client = anthropic.Anthropic()

response = client.messages.create(
    model="claude-opus-5-6",
    max_tokens=4096,
    messages=[{"role": "user", "content": "Which region sold the most last quarter?"}],
    tools=[
        {"type": "code_execution_20260120", "name": "code_execution"},
        {
            "name": "query_database",
            "description": "Execute a SQL query. Returns a list of rows as JSON objects.",
            "input_schema": {
                "type": "object",
                "properties": {"sql": {"type": "string"}},
                "required": ["sql"],
            },
            "allowed_callers": ["code_execution_20260120"],
        },
    ],
)
```

The code execution tool version must be `code_execution_20260120` or later, and the model must support the feature. Claude Haiku 4.5 accepts that tool version but doesn't support programmatic tool calling.